**Q: We're adding a router so a single chat can hop between Claude models. Beyond keeping history unedited, is there anything new to worry about with preserved thinking?**

One more thing applies: the model check. When you replay earlier `thinking` blocks to the Claude API, the prefix check confirms that the conversation before each block is unchanged. Once a conversation reaches more than one model, a second test matters, which asks whether the model now handling the request can read a block that another model produced.

Any multi-model harness meets it, whether it hands simple turns to a lower-cost model, fails over when the primary is unavailable, or upgrades from the model the chat began on. The model check and the prefix check share the same API response.